**Reference: The Tool Names of the Datarails FinanceOS Connector for Claude**

The Datarails FinanceOS connector links Claude to a company's consolidated financial data. Its marketplace listing shows 24 tools, and every name begins with one of four prefixes: 12 with `get_`, six with `list_`, four with `start_` and two with `profile_`. The grouping below follows the tool names.

*Paired start and result tools (8).* Aggregations and distinct values each have start tools and matching result tools, in a `by_alias` form and a `by_id` form.

- Aggregations: `start_aggregation_by_alias`, `start_aggregation_by_id`, `get_aggregation_result_by_alias`, `get_aggregation_result_by_id`
- Distinct values: `start_distinct_values_by_alias`, `start_distinct_values_by_id`, `get_distinct_values_result_by_alias`, `get_distinct_values_result_by_id`

*Finding and reading data (6).* Three are list tools: `list_data_models`, `list_business_metrics` and `list_aliased_fields`. Three are get tools: `get_fields_by_id`, `get_data_by_alias` and `get_data_by_id`.

*Profiling (2).* The tools are `profile_categorical_fields` and `profile_numeric_fields`, and they are the only two that use the `profile_` prefix.

*Remaining tools (8).* These are `get_currency_rates`, `list_xl_functions`, `list_filebox`, `list_company_profile_sections`, `get_company_profile_sections`, `get_org_users`, `get_connector_status` and `get_workflow_guide`.

The four groups add up to the full count: 8 + 6 + 2 + 8 = 24. All four `start_` tools sit in the first group, where each has a `get_` counterpart with `result` in its name.